After one catering software company bought another, an engineer copied the acquired product's saved menu planning chats into the parent system and resumed them from the parent's own, unlinked account. Every Messages API call to Claude Haiku 5.5 succeeded, so the import was marked complete.

Success hides a loss here. Those chats contain thinking blocks, the content blocks that carry Claude Haiku 5.5's reasoning, and such a block works only in the account that produced it or in an account linked to it. When any other account sends one, the API drops the block before the model receives it, and the request completes without that reasoning. A successful status therefore doesn't show that the reasoning arrived. To keep it, the engineer should replay each imported chat through the account that originally produced it.